The scope `read:org_audit` gives a security-audit integration read-only access in three places. In the Plugins API for Claude Enterprise organizations, it unlocks all `GET` endpoints, including the archive download at `GET /v1/organizations/plugins/{plugin_id}/versions/{version}/content`. It also unlocks the read endpoints of User management and those of the Compliance API. Nothing can be written with it, and marketplace validation, the check of marketplace content before connecting it, is outside its reach.